**Checking which packages a Claude API cloud environment lists**

To see that a retrieved environment lists `pandas` and `numpy`, a client reads the array `"pip": ["pandas", "numpy"]` in the sample response of `GET /v1/environments/{environment_id}`, the Claude API's beta Get Environment endpoint. Separate arrays named `apt`, `cargo`, `gem`, `go` and `npm` cover the other package managers, and the sample leaves them empty. Together with `"type": "packages"`, these six arrays make up the object found at `config.packages`.